`extract_plan_from_text` is a Python helper shown in the Claude Cookbook's chief of staff notebook for pulling a plan out of text that a Claude Agent SDK agent produced in plan mode (`permission_mode="plan"`). It searches for the content between `<plan>` tags, strips it, and returns `None` if the tags are missing or the content is empty. A length check also rejects tagged content of 200 characters or fewer.

```python
import re

def extract_plan_from_text(text):
    """Extract content between <plan> tags, return None if not found or empty."""
    match = re.search(r'<plan>(.*?)</plan>', text, re.DOTALL)
    if match:
        extracted = match.group(1).strip()
        if len(extracted) > 200:
            return extracted
    return None
```